`web_fetch` is the name shared by every version of the web fetch tool in the beta Messages API of Claude Platform (POST `/v1/messages`). The name is how the model calls the tool and how it appears in `tool_use` blocks, so it stays fixed. The version is chosen through `type`, which takes one of four values: `web_fetch_20250910`, `web_fetch_20260209`, `web_fetch_20260309` or `web_fetch_20260318`. A definition of the `web_fetch_20260209` version looks like this:

```json
{"type": "web_fetch_20260209", "name": "web_fetch"}
```